After moving to Claude Sonnet 5.5, a patent-search assistant began returning 400 errors, always just after finishing one invention and starting the next. At that point the application's own code rewrites earlier, lengthy search results into brief stubs.

That routine is a client-side prune. Anthropic tested one on an earlier model without preserved thinking: at each task boundary, agent code replaced every search result of over 2,000 characters with a one-line extract.

It must not be used on models with preserved thinking, which include Claude Haiku 5.5, Claude Sonnet 5.5, Claude Opus 5.5 and Claude Fable 5.2. On these models, when an application edits an earlier turn such as a tool result, the thinking blocks that already follow it become invalid, and the request can get a 400 error. The developer should remove the routine and use the Claude API's server-side compaction instead.